Which regulatory pathway a medical device follows, and which requirements it faces, is determined by its classification as Class I, II or III. That is the position taken in the notes for Claude that close the research step of the clinical-trial-protocol skill, which Anthropic publishes in its anthropics/healthcare GitHub repository. The same notes single out predicate devices, which Claude finds through the 510(k) Database, as critical to device research.